An engineering manager is drafting a twelve-step list of instructions for Claude in the busy company-wide channel. The job is to gather her notes on each team member ahead of promotion discussions.

Two adjustments apply when picking work for Claude Tag. First, she should think about the outcome she wants and set the step list aside. A useful exercise is to imagine delegating to a colleague who understands the workspace completely and to ask what she would want that colleague to pull together or figure out. Second, she should check who can see the work where she posts it. Promotion notes are sensitive, and sensitive work belongs in a private channel, so she moves the request there before sending it.